Priya maintains a billing library and has been copying every source file into a backup folder before she lets Claude touch it, because she isn't sure when she gets a say. The Claude Code VS Code extension gives her three points at which to check Claude's work. Before Claude starts, she can approve a plan by using the **Plan** permission mode. While Claude works, she can review each edit as Claude proposes it, in a diff that opens in the editor when Claude asks permission to edit a text file. Afterward, she can read the changes by running **Claude Code: Review Session Changes** from the Command Palette.

To undo edits, she rewinds her files to an earlier message with **Rewind code to here** in the chat panel. There are things that rewinding can't undo or can overwrite.